Owen is an Admin of his company's Claude Console organization. He opens the settings of the OAuth app that lets users log in with Claude and can't find the company's connector anywhere. A colleague in marketing manages the directory listing from her own claude.ai account.

Signing in with Claude (beta, for remote connectors with a Verified listing) needs one Claude account that manages both the OAuth app and the listing. The connector appears in the app's settings only for an Admin of the Console organization who also manages the listing on claude.ai. Owen holds one half and his colleague holds the other, so the company has to bring both into a single account. His company is on the Team plan, where that account should be an Owner or Primary Owner. The same holds on an Enterprise plan.